A travel planning agent keeps long conversations with slow fare searches, and its cleanup code deletes everything before any `compaction` block. The developer needs a safer rule for when deletion is allowed.

The agent runs on the Claude Messages API with the `compact_20260112` edit, which compacts at a token threshold, and with async tools, where a slow call gets `status: "running"` and a later result. First check the block's `content`. A value of `null` means no summary was generated. The API ignores such a block and nothing was compacted, so retain the original messages.

Messages kept because a call was running at an earlier block can go later. Once a subsequent `compaction` block has a summary and no call was running at it, everything before that block can be dropped. Doing so also undoes any `tool_addition` or `tool_removal` block in the dropped messages.